When a Rust application needs Claude Managed Agents (beta) through one of the Anthropic SDK's cloud platform clients, the choice of client is limited. Most importantly, having a cloud platform client in the Rust SDK does not guarantee that it can create agents or environments. Among those clients, the Managed Agents methods exist on exactly two: `platforms::aws` and `platforms::google_cloud`.